**What does the Windsor.ai for Paid Media plugin connect to?**

It includes a connector named Windsor Paid Media, which connects to `mcp.windsor.ai`. The names are close but refer to different things: Windsor.ai for Paid Media is the whole plugin in the Claude marketplace, made by Windsor.ai for creating, changing and reporting on ad campaigns from Claude, while Windsor Paid Media is the connector inside it. The plugin also contains per-platform skills such as `google-ads` and slash commands such as `/campaign-report`.